A coding agent that tidies up its third message on turn twenty pays twice on the Claude API. The prompt cache starts over, and if the model runs the preserved-thinking check, reasoning it produced earlier becomes invalid, since thinking blocks belong to the specific conversation that generated them. Both losses have the same triggers: changing `system`, changing `tools`, or altering earlier messages. Avoiding them takes a single habit, which is to freeze `system` and `tools` for the session and treat `messages` as append-only.